`prefersReducedMotion` is a Claude Code accessibility setting that controls animation in the interface. When its value is `true`, Claude Code reduces or removes spinners, shimmer, and other animations. It is set in a Claude Code settings file and is a separate option from screen reader mode:

```json
{
  "prefersReducedMotion": true
}
```